# Questions and Answers: Limits the /pre-meeting Skill Sets on Claude

`/pre-meeting` is the review-prep skill in Anthropic's Claude for Financial Advisors plugin. It sends holdings to a portfolio analytics platform (for example BlackRock Advisor Center) and topics to a research platform (for example Capital Group).

**Can an advisor let Claude pick a stand-in for a position that the security search couldn't resolve?**
No. The skill says that "You choose" authorizes a substitution without making it. Risk, scenario and concentration figures in Portfolio Review are all read against the base that a proxy sets, and selecting one is a judgment the skill doesn't make. Claude returns the search results, explains each candidate and notes that exclusion is an answer. Until the advisor names a security or excludes the position, it remains unresolved.

**May Claude adjust the holdings if the platform rejects the save?**
It may not merge holdings, drop a position, change a weight or insert an unnamed proxy. The instruction is to report the rejection in Portfolio Review with the platform's stated reason and skip the analytics for this prep. Performance and drift data from the portfolio data system stay in. The platform's limits are not restated, since the platform changes them and a copy could become wrong.

**What if only one account is rejected?**
Claude offers to analyze the rest without it, with the total visibly adjusted. The choice belongs to the advisor, and the account itself is left as it is.

**What does the research subagent learn about the client?**
Nothing. It receives the platform's name, the exact tool names, the topics in plain words and any requested content type, collection, author or period. Names, holdings, balances and ages are excluded. With more than one connection, Claude passes the tools of the one the advisor names, otherwise the first found, and says which in chat.